# Reference card: Return and Cmd+Return in Claude Slides and Claude Design comments

When you comment on a deck in Claude Slides or a design in Claude Design, the effect of Return depends on where focus is. Both editors are available on Free, Pro, Max, Ultra, Team, and Enterprise plans; on Enterprise they turn on by default on October 15, 2026, and owners can enable them before that date. Return is the key labeled Enter on Windows keyboards.

Comment mode is the state in which the next thing you choose gets a comment. While it is on, Tab advances through the available targets. A deck offers the slide and then each object on it, and a design offers each artboard.

| Where focus is | Goal | Mac | Windows |
| --- | --- | --- | --- |
| A target in comment mode | Open the "Add a comment" box, with focus inside it | Return | Enter |
| A new comment or a reply | Post it | Return, or Cmd+Return | Enter, or Ctrl+Enter |
| A posted comment you are editing | Save the edit | Cmd+Return | Ctrl+Enter |

The last row is the exception. Posting accepts either key, while an edit is saved only with the modifier, and Return on its own doesn't save it. Cmd+Return (Ctrl+Enter on Windows) therefore covers all three cases of posting, replying, and saving an edit.

Once a new comment is posted, it opens with focus in its reply field, so anything you type next goes into a reply to that comment.